An HTTP forward proxy can carry the outbound traffic of an MCP tunnel stack in Claude Enterprise. Two parts of the stack can use it to reach Anthropic: the setup component and the tunnel client. The arrangement also works when the forward proxy intercepts TLS. The forward proxy belongs to your network, and it is a different component from `mcp-proxy`, which is the stack's own proxy.